**Before I file a ticket with our mail admins: what must be in place for self-hosted Claude Managed Agents to send risk detection email?**

You need two things. The first is on your side: a self-hosted Claude Managed Agents release that includes risk detection. Upgrade every server before you configure email.

The second is what to ask the mail admins for: an SMTP server that offers STARTTLS with a certificate your server trusts. A certificate from your own certificate authority works once you configure the server to trust that authority. Your server must also reach the SMTP server directly, on port 587 unless you set another one in `mail.port`. Don't accept port `465`, because the server connects only with STARTTLS and doesn't start with that value.